On her second week at a university's research office, a new analyst doesn't yet know which tables hold enrollment numbers. She would like Claude to help her find the data, look at a few rows and then run a real analysis, but she worries about launching a query that runs too long or returns far too much.

The Starburst plugin in the Claude marketplace addresses each step. According to its listing, the Starburst MCP server enables governed data discovery, lightweight sampling, and execution of analytical queries across Starburst catalogs. Discovery covers finding the tables, sampling covers the quick look at some rows, and analytical queries cover the analysis itself.

The listing also says that the server does this while enforcing existing permissions, timeouts, and result-size limits. Those controls stay in force when Claude uses the server's read-only SQL tool, `readOnlyQuery`.